An analytics tool turns plain-English questions into SQL on Claude Opus 4.6. Its authors pinned the randomness low and gave the model a fixed allowance for reasoning, so each Messages API request carries fields like these:

```text
temperature: 0
top_p: 0.9
thinking: {type: "enabled", budget_tokens: 8000}
```

None of them belongs in a request to `claude-fable-5-2`. Code coming from Claude Opus 4.6 or earlier removes `temperature`, `top_p` and `top_k`. It also removes manual extended thinking, the `enabled` form with `budget_tokens`, which returns a 400 error on Claude Fable 5.2.

The replacement for the token budget is an effort level. Claude Fable 5.2 always uses adaptive thinking, deciding when and how much to think, and the `effort` parameter controls how deeply. All five levels are supported and the default is `high`, so the authors choose one by testing on their own evals.